Purpose, audience and a specific aesthetic direction are settled first, and code is written afterward. The direction might be retro-futuristic, luxury, playful, brutalist or maximalist, among other possibilities. Identifying these three elements establishes a design framework ahead of any coding, and this is the working order that the Claude marketplace listing describes for the Frontend Design plugin.